A database engineer is asked to design a table for what an online store's assistant remembers about shoppers and sellers. What should one row contain?

In Anthropic's "A guide to the anatomy of effective commerce agents" (September 2, 2026), a remembered fact is a small typed record with four parts: a key, a short value, a category, and the session it came from. The guide's example keys are `shoe_size`, `default_store` and `preferred_report_cadence`. These records live in the database the company already operates, where they stay queryable and join to existing user data.

Keys come from two places. Some are decided up front, and every user gets them. The rest are discovered by the extractor, a separate agent that reads the conversation asynchronously and creates, updates or deletes facts. Her design therefore has to accept keys beyond the fixed set.